**Extra latency and search costs on child-dose questions**

Questions about a child's over-the-counter medicine dose can take longer and incur search costs in an application that gives Claude web search, for example through the web search tool. The cause is a lookup before the answer: Claude Fable 5.2, Claude Opus 5.6 or Claude Sonnet 5.6 finds the product's label, then verifies it using an official copy such as DailyMed. The model does so when its system prompt contains the medication dosing block, Anthropic's model-specific `<medical_guidance>` text.